# Practice Problems: Claude Sonnet 5 Prices and Cache Read Rates

All rates are per million tokens (MTok). With prompt caching, a *write* stores prompt content and a *read* reuses it.

Claude Sonnet 5 rates: input $2, output $10, 5-minute cache write $2.50, 1-hour cache write $4, cache read $0.20. The Batch API takes 50% off input and output.

**Problem 1.** A job on Claude Sonnet 5 uses 6 MTok of uncached input and 1 MTok of output. Find the cost with and without the Batch API.

*Solution.* At base rates, 6 × $2 + 1 × $10 = $22. Through the Batch API the total is $11.

**Problem 2.** How much more does writing 2 MTok to the 1-hour cache cost than writing it to the 5-minute cache on Claude Sonnet 5?

*Solution.* $8 against $5, a difference of $3.

**Problem 3.** Current base input / output prices are $8 / $40 for Claude Fable 5.2, $4 / $20 for Claude Opus 5.6, $2 / $10 for Claude Sonnet 5.6, and from $0.10 / $0.50 for Claude Haiku 5.5. A student multiplies each input price by 10% to obtain cache read prices. What is wrong?

*Solution.* The percentage depends on the model. Ten percent is right for Claude Sonnet 5. The rate is 5% on Claude Opus 5.6, Claude Opus 5.5, Claude Sonnet 5.6, and Claude Sonnet 5.5, and 2.5% on Claude Fable 5.2, Claude Mythos 5.2, Claude Fable 5.1, and Claude Mythos 5.1. Corrected reads are $8 × 2.5% = $0.20 for Claude Fable 5.2, $4 × 5% = $0.20 for Claude Opus 5.6, and $2 × 5% = $0.10 for Claude Sonnet 5.6.